**Is it redundant to put domain lists on the web tools when my `limited` environment already has `allowed_hosts`? I'd rather maintain one list.**

The environment list does apply. In Claude Managed Agents (beta), a web tool with no list of its own, running in a `limited` environment, returns pages and results only from hosts in `allowed_hosts`. You should still set `allowed_domains` on the tool. Keep in mind that `allowed_hosts` serves more than the web tools. Suppose you add `help.example.com` so that `web_fetch` can read your help center: code running in the sandbox can now send requests to that host too. A prompt injection could use any host the sandbox reaches to copy files out, so add only hosts you operate or trust.